The message in a `403` response from the Admin API `desktop_config` endpoint helps diagnose scope problems. When the cause is a missing scope, it lists the scopes the key has and names the one that the request requires. For the Claude Desktop Enterprise Admin Console configuration, reads need `read:desktop_config` and writes need `write:desktop_config`. A `403` can also mean that the key isn't an organization-level key; the scope listing applies to the missing-scope case.